**Can the 400 handler be removed after a clean test?**

No. A team that sent invalid thinking to Claude Sonnet 5.5 and got a 200 response has learned about that request alone; a later one might be rejected. The reverse holds too: seeing a 400 error once doesn't mean failing blocks will never reach Claude. So long as the beta setting `prefix_mismatch_behavior` stays unset, the code needs both paths for a failed prefix check: catching the error and monitoring for blocks that got through. Append-only history or setting `"error"` on every request gives one consistent result.